In Anthropic's Bio-Research plugin, the Adversity Response Planning skill explains why it considers adversity opportune for a researcher. According to the skill, adversity forces deep thinking about alternatives, and it removes sunk-cost bias because the path is blocked anyway. It often leads to better projects than the original plan. The skill adds that adversity develops critical problem-solving skills and makes the researcher resourceful.